A style guide, an earlier piece of work that turned out well, and constraints particular to a role or an audience are all examples of context that only the user holds. Handing them to an AI model at the start can change the result of an otherwise identical request, lifting it from a mediocre draft to output that is actually useful. Claude Academy's AI Capabilities and Limitations course sums up this effect with the phrase "context is leverage."